Staff at an architecture firm complain that Claude can no longer open `/docs-old` or `/private/docs/plan` on the project server. The admin had meant to shut off only the `/docs/` folder and had typed `/docs` as the path.

In the Claude Tag API (beta, Claude Enterprise organizations only), a path pattern in a Bundle's domain entry is a regular expression that can match at any position in the path. `/docs` therefore hits `/docs`, `/docs-old` and `/private/docs/plan`. A leading `^` ties the match to the start: `^/docs/` covers paths under `/docs/`, though not `/docs` itself. This Python SDK update replaces the stored list, and the fields left out keep their values:

```python
import anthropic

client = anthropic.Anthropic()

domain = client.beta.organization.claude_tag.bundles.domains.update(
    "apr_01Tk7mWb4XcQ9dF2yLs8Vn3e",
    bundle_id="capp_011CZkZjLP1cWxj5EtMmdgbq",
    match={"path_patterns": ["^/docs/"]},
)
```